**Whom the "phone a friend" prompt prefers as reviewers**

Claude Academy's "phone a friend" prompt asks Claude to search a user's connected email for people who can review a piece of work. It tells Claude to prefer those who know the subject and will push back over those the user simply emails a lot. The prompt lists four kinds of people to search for: those who have gone back and forth with the user on the topic, get copied on it, have answered the user's questions about it, or own the decision the work feeds into.